The MCP tunnel is the right choice when a public endpoint is ruled out for a Model Context Protocol (MCP) server that Claude needs. It gives Claude a path to the server inside your private network, over connections that start in that network. This applies in Claude Enterprise, where tunnels are available, and on Claude Platform, where they are in research preview. A server already reachable from the internet is a different case and gets a direct connection.